**Comparison: Bond Futures Basis, FX Carry Trade and Option Volatility in the LSEG plugin for Claude**

Three workflows in the LSEG plugin for Claude look for trade opportunities in different markets, and each centers on setting one measure against another.

| Workflow | Starting point | Central comparison | Stated aim |
|---|---|---|---|
| Bond Futures Basis | Cheapest-to-deliver bond; gross and net basis | Implied repo against market repo | Assess basis trade opportunities |
| FX Carry Trade | Spot and forward curves | Carry-to-vol ratios across tenors | Evaluate carry opportunities; assess vol skew for risk signals |
| Option Volatility | Vol surface; specific options priced with full Greeks | Implied against realized volatility | Identify trading opportunities |

In these names, "vol" is short for volatility, a tenor is a time to maturity, and the Greeks are the measures of an option's sensitivity to its pricing inputs. The cheapest-to-deliver is the bond that costs least to deliver into a futures contract.

Bond Futures Basis and Option Volatility share a structure. Each takes an implied figure and checks it against a counterpart: the first compares implied repo to market repo, and the second compares implied volatility to realized volatility.

FX Carry Trade and Option Volatility both use volatility, but for different purposes. In FX Carry Trade, volatility scales the carry through the carry-to-vol ratio, and vol skew is assessed as a risk signal. Option Volatility analyzes the vol surface itself and prices individual options.